**Two questions before starting Claude's shell: where, and as whom?**

A team wiring up the bash tool (`bash_20250124`) on the Claude API will be executing any command Claude requests, so the placement of the shell and the account behind it both matter. For placement, the answer is somewhere walled off, for example a virtual machine or a container. For the account, the answer is the user with the fewest privileges that can still complete the job. Together these are the tool's core security requirement: an isolated environment plus a least-privileged user.